# One file, two transports: the mcp-builder example server for MCP TypeScript SDK v2

Anthropic's anthropics/skills repository includes the mcp-builder skill, and its Node/TypeScript MCP Server Implementation Guide (SDK v2) contains a complete Model Context Protocol (MCP) server written as a single file. The server wraps a placeholder "Example API" and offers two tools, `example_search_users` and `example_get_user`. It speaks stdio unless the environment variable `TRANSPORT=http` is set, in which case it serves Streamable HTTP.

Five import lines supply everything the file needs:

```typescript
import { createMcpExpressApp } from "@modelcontextprotocol/express";
import { toNodeHandler } from "@modelcontextprotocol/node";
import { createMcpHandler, McpServer } from "@modelcontextprotocol/server";
import { serveStdio } from "@modelcontextprotocol/server/stdio";
import * as z from "zod/v4";
```

The design rests on a server factory, a function that constructs an `McpServer` and registers its tools. Here the factory is `createServer(): McpServer`. Both transports receive the function itself and call it at different rates: `serveStdio` runs it once for each connection, and `createMcpHandler` runs it once for each HTTP request. The client for the upstream API lives outside the factory, at module scope, so all server instances share it.

The last block of the file chooses the transport:

```typescript
if (process.env.TRANSPORT === "http") {
  const handler = createMcpHandler(createServer);
  const app = createMcpExpressApp(); // express.json() plus Host/Origin checks for localhost
  const nodeHandler = toNodeHandler(handler);
  app.all("/mcp", (req, res) => void nodeHandler(req, res, req.body));

  const port = Number(process.env.PORT ?? 3000);
  app.listen(port, "127.0.0.1", () => {
    console.error(`example-mcp-server listening on http://127.0.0.1:${port}/mcp`);
  });
} else {
  serveStdio(createServer);
  console.error("example-mcp-server running on stdio");
}
```

In the HTTP branch the app binds to 127.0.0.1, on the port named by `PORT` or on 3000 when that variable is unset. The stdio branch hands the factory to `serveStdio` and announces itself through `console.error`.